The Skill sharing toggle in Claude is on by default for Team plans and for Enterprise plans that haven't set a skills preference. For organizations with HIPAA readiness or other regulated configurations, skills and skill sharing are off by default, and an admin can enable them. The toggle for sharing with groups, on Enterprise plans only, also starts off. An owner must enable at least one toggle on the "Policy" tab of Organization settings > Plugins & skills before "Share" appears. With custom roles, your role also needs the Share skills with groups capability.